Field technicians upload inspection reports to a maintenance app. Some pages are scanned sideways, some are blurry, the cover template uses a decorative typeface, and yearly compilations are enormous. The developer wants better results when these PDFs go to the Claude API.

Preparing the files is the recommended step, and it matters because PDF support gives Claude an image of each page along with its extracted text. For optimal results, use standard fonts, make sure the text is clear and legible, and rotate pages to their proper upright orientation. Large PDFs should be split into chunks when needed. A request allows at most 600 pages, or 100 when its context window is under 1M tokens, and dense documents can fill the context window before reaching that limit. The app can therefore swap the template's font, straighten sideways scans, request clearer copies and send compilations in sections.